**`canUseTool` in the Claude Agent SDK**

`canUseTool` is a callback that an application passes in its query options to receive Claude's tool approval requests and clarifying questions. The TypeScript SDK spells the option `canUseTool`, and the Python SDK spells it `can_use_tool` on `ClaudeAgentOptions`. Claude sometimes has to check in partway through a task, for instance to get permission before it deletes files or to ask which database a new project should use. The callback gives the application a place to show that request to the user and hand the decision back so Claude can continue.